**Pull request description: harden the city lookup call (Python SDK)**

*Summary.* Our call to `claude-opus-5-6` uses JSON outputs, the Claude API's structured outputs mode that is configured through `output_config`. The old code parsed whatever came back and sometimes crashed on short or empty text.

*Changes.*

1. Parsing now happens only when `stop_reason` is `end_turn`; any other value means the output might not fit the schema. (For a strict tool's input, the matching gate would be `tool_use`.)
2. The token limit is now a parameter, and a `max_tokens` stop triggers one retry at a higher value. The target is room for about twice the expected output, counting thinking.

```python
import json
import anthropic

client = anthropic.Anthropic()

def find_city(text, limit):
    return client.messages.create(
        model="claude-opus-5-6",
        max_tokens=limit,
        messages=[{"role": "user", "content": f"Extract the city: {text}"}],
        output_config={
            "format": {
                "type": "json_schema",
                "schema": {
                    "type": "object",
                    "properties": {"city": {"type": "string"}},
                    "required": ["city"],
                    "additionalProperties": False,
                },
            }
        },
    )

note = "Ship the crate to Lisbon."
response = find_city(note, 2048)
if response.stop_reason == "max_tokens":
    response = find_city(note, 4096)

if response.stop_reason == "end_turn":
    texts = [block.text for block in response.content if block.type == "text"]
    print(json.loads(texts[-1])["city"])
else:
    print(f"No usable output: {response.stop_reason}")
```

*For reviewers.* Tiny output with a `max_tokens` stop is not a contradiction. Such a response can end before it reaches the limit, thinking tokens are charged against the limit (thinking is on by default for many models), and output that the response never returns can count as well.

*Follow-up, not in this change.* The API can answer 429 or 529 while compiling a JSON output schema, before Claude has run. Those requests should be queued and retried later.